A front-end developer approves the same test command in Claude Code's terminal interface, then copies the saved rule by hand into the team's file so that colleagues benefit too. He wonders whether the copying step can be skipped.

In the Claude Code extension for VS Code, it can. The permission approval card there lets him choose which file receives the saved rule, and the project's shared file, `.claude/settings.json`, is one of the options. Picking it changes the rule for everyone on the project, so the choice deserves a moment's thought. In a git repository he commits the file for teammates to get it, and `allow` rules in it apply once each teammate trusts the folder.

The CLI offers no such choice. It writes these rules only to his local file, `.claude/settings.local.json`.